# Planning Note: Choosing a CVP Tier for a Utility's Red Team

**Question.** A critical infrastructure operator with offensive testing needs is weighing Red Team Access against Specialized Access in Anthropic's Cyber Verification Program (CVP), which eases Claude's cyber safeguards for verified security work. Both tiers are for organizations only, on Enterprise and API plans.

**Who tests?** If the utility depends on outside testers, the testing firm should apply. This note assumes an in-house team.

**Red Team Access evidence.** An in-house team prepares all of the following:
- Proof of the security program. Options are the latest annual report's cybersecurity section, a current ISO/IEC 27001 certificate or SOC 2 Type II report, a paid bug bounty program at least 12 months old, or, for critical infrastructure operators, a sector security obligation.
- The testing team's name, lead, and approximate headcount.
- Confirmation that every test has advance authorization from someone with authority over the systems.
- One of three items: offensive security certifications such as OSCP, GPEN, or CREST Registered Tester; public evidence such as research or conference talks; or a redacted internal test report.
- The sector registry listing, required of critical infrastructure operators.

**Specialized Access bar.** This tier serves organizations specifically focused on red teaming systemically important infrastructure, and most critical infrastructure organizations working on defense don't need it. Anthropic reviews each application in depth with the US government. The utility would have to show authorization to test such systems and detail what it can't accomplish in Red Team Access. It would attest to the Red Team controls (phishing-resistant MFA, API keys replaced at least every seven days, company-domain accounts, organization-controlled devices, outbound network controls, background checks) plus single sign-on and managed devices with malware protection.

**Decision.** The team can't name an activity beyond Red Team Access, so it applies for that tier.